Which API paths share the rule that Claude Managed Agents (beta) is ineligible for HIPAA and, with one exception, for zero data retention (ZDR)? The exception is narrow, covering self-hosted Managed Agents under Legacy ZDR. The rule reaches the agent, session and environment resources that a scheduled deployment draws on when it starts a session on its cron schedule. By path, the applicable endpoints are `/v1/sessions` for sessions, `/v1/agents` for agents and `/v1/environments` for environments.